**Turning off product-usage analytics in a third-party Claude Desktop deployment**

Product-usage analytics, free of message content, are produced by Claude Desktop and by Claude Code. One setting blocks them while the app is in third-party (3P) mode, and it has added effects: Claude Code no longer sends error reports, its plugins no longer auto-update unless Claude Code's settings allow it, and other nonessential requests to Anthropic cease. That setting is "Block nonessential telemetry", the boolean key `disableNonessentialTelemetry`. Version 1.2581.0 introduced it, and it is `false` by default.